`meeting.deleted` is triggered over Zoom WebSockets when a meeting is deleted. Its sample payload in the WebSockets event reference of the partner-built Zoom plugin, found in Anthropic's knowledge-work-plugins repository, is small: `payload.object` contains only `id`, `uuid` and `host_id`, with no topic or time fields.

```json
{
  "event": "meeting.deleted",
  "payload": {
    "account_id": "abcD3ojkdbjfg",
    "object": {
      "id": 1234567890,
      "uuid": "abcdefgh-1234-5678-abcd-1234567890ab",
      "host_id": "xyz789"
    }
  }
}
```